**Do I have to opt in with a header to use `fallbacks`?**

*A teammate's code sends `server-side-fallback-2026-06-01`, but the sample I copied has a July date. Is one wrong? Can we drop it altogether?*

Both are valid, and you can't drop it. Server-side fallback, which has the Claude Messages API retry a refused request on another model, is in beta, so each request needs either `server-side-fallback-2026-07-01` or `server-side-fallback-2026-06-01` as its beta header. In the Python SDK, pass it through `betas`:

```python
client = anthropic.Anthropic()

response = client.beta.messages.create(
    model="claude-opus-5-6",
    max_tokens=1024,
    fallbacks="default",
    messages=[{"role": "user", "content": "Explain bounds checking in C."}],
    betas=["server-side-fallback-2026-07-01"],
)
print(response.model)
```

The printed value is the model that answered.